`/init` is a Claude Code command that is run once per project:

```
/init
```

It generates a file named `CLAUDE.md` at the project root, which captures the codebase's conventions. Claude reads `CLAUDE.md` automatically when each session starts, so later responses are already tailored to the project. Running `/init` is the single highest-value setup step in Claude Code.